# Worked example: one provisioning run, two incomplete responses

A Go service uses the Admin API to create workspaces and connect them to customer-owned storage, a bucket that the organization owns and uses with Enterprise Frontier Safeguards (beta). One run produces two responses that both describe unfinished work, and they call for opposite handling.

**First response: the create request.** The service asks for a new workspace and gets back `workspace_created_incomplete`. The workspace exists at this point, so the engineer stops the service from repeating the call, because a second create would leave the organization with two workspaces. She reads the response's message, which in this case says to update the workspace, as it usually does. The ID to update is in `error.details.workspace_id`.

Her organization doesn't have Legacy Zero Data Retention (ZDR), so she sends the update. In an organization that does have Legacy ZDR, a message saying to update the workspace is handled differently: archive that workspace and create a new one.

**Second response: an update to another workspace.** Later in the run, a response says that some of the request's changes might have been saved and others not. Its message says to set `safeguards_storage` to `none` first. In Go the field is written `SafeguardsStorage`, the same spelling that C# uses, while Java and PHP write `safeguardsStorage`. She sets the field to `none`, then sends the original request again without editing it.

She doesn't need to work out which changes went through and strip them from the request, because changes that were already saved aren't repeated. Had the message not mentioned `none`, she would have gone straight to resending the same request.